**Rates for Claude Haiku 4.5, Sonnet 5 and Opus 5 in August 2026**

Claude Haiku 4.5, Claude Sonnet 5 and Claude Opus 5 were listed at these rates per million tokens in August 2026:

| Model | Input | Output |
|---|---|---|
| Claude Haiku 4.5 | $1 | $5 |
| Claude Sonnet 5 | $2 | $10 |
| Claude Opus 5 | $5 | $25 |

A token is a piece of the text that a model processes. These figures are dated, and Claude's pricing page has the rates in effect now.